**Logging why requests were declined**

An application that records the policy category behind each declined Claude Messages API request finds it in the response's `stop_details` object. Normally that field is `null` unless `stop_reason` is `refusal`. A non-null check is still an unreliable refusal test, because with the Resumable Messages beta enabled the object is present on every response, with a `type` that repeats `stop_reason`. Logging code can check for the `refusal` stop reason first and then read the category.